A brand manager at a wealth management firm worries that general slide guidance will override the house look her team maintains. The formatting standards of the pitch-deck skill, part of the Pitch Agent plugin in Anthropic's anthropics/financial-services repository, point the other way: they are best practices meant to be adapted to the specific template being used.

Adaptation covers four areas. For colors, use the template's brand colors rather than prescribing specific ones. For fonts, use the template's font family. For spacing, match the conventions that the template already has. For layout, follow the template's section structure. Under these standards, a deck built on her firm's template takes its palette, typeface, spacing and section arrangement from that template. Some principles still hold whatever the template, such as text being readable against its background.